**Q: We already mount private code repos with a GitHub token. Does pulling skills from one call for extra auth setup?**

It doesn't. In Claude Managed Agents (beta), a private repository that holds skills is mounted like any other, using the personal access token flow you already have. The token goes in the `authorization_token` field of the `github_repository` resource, shown here as a Python entry for the session's `resources` list:

```python
{
    "type": "github_repository",
    "url": "https://github.com/org/repo",
    "authorization_token": "ghp_your_github_token",
}
```

The requirement to confirm is that this token has access to that particular repository. If your skills live in a different private repository from your code, check that the token covers it. The field is spelled `authorizationToken` in Java and PHP, and `AuthorizationToken` in C# and Go.